**What counts as silence for a workflow agent**

Waiting on one of its own tool calls does not push a Claude Code workflow agent toward a restart, and neither does a pause for a usage-limit reset. Claude Code leaves both out when measuring how long a subagent in a dynamic workflow has gone without producing output. Once the remaining silence lasts too long, the attempt is ended. The length of time Claude Code allows is called the stall window.